# Pull Request Review: Merging MCP Specification Changes Around the Freezes

Below are a reviewer's comments on three hypothetical pull requests to the Model Context Protocol specification, applying SEP-3398 (accepted 2026-10-14). In that process, soft freeze comes 2.5 months before release and hard freeze one month before.

**PR 1: an accepted SEP, one week before soft freeze**

> The specification text and schema changes are here, and the reference implementation is complete. The changelog entry is missing, as are the conformance tests that SEP-2484 requires for this proposal. Being Accepted does not satisfy the cutoff: every SEP in the release must be Final and merged at soft freeze, and all applicable requirements must be met before merging. The author asked whether the unfinished SDK work blocks this. It does not, since a SEP can reach Final without SDK implementations. SDK maintainers should nonetheless have started at acceptance, so please check for ambiguities or interoperability findings they have reported while changes are still possible.

**PR 2: a wording fix plus a new capability, after soft freeze**

> Please split this. Release managers have published the frozen scope and the deferred proposals. Until hard freeze, only bug fixes, polish, and clarifications inside that scope are allowed. The wording fix qualifies and must merge before hard freeze, with normal review and applicable testing. The new feature belongs to a later cycle, as a substantial redesign would.

**PR 3: a correction approved earlier, still unmerged at hard freeze**

> The earlier approval gives no exemption from the freeze rules in effect at merge time. Likewise, a vote is governed by the rules in force when it concludes, even if it opened before a freeze, and scheduled votes must conclude and pass before the applicable freeze. This change now has to meet the emergency criteria and the full Core Maintainer voting requirements.